**Q: What do I need in place before starting on Zoom Cobrowse?**

The Cobrowse SDK get-started guide in the Zoom plugin, part of Anthropic's knowledge-work-plugins repository, names three prerequisites for integrating the Zoom Cobrowse SDK, which adds collaborative browsing to a website. First, the Zoom account needs SDK Universal Credit. Second, you need an SDK Key and Secret, the credential pair that you find in Zoom Workplace. Third, you need a token server for JWT generation. A JWT (JSON Web Token) is a signed token, and the guide has you generate these tokens on your own server so that the SDK Secret stays protected.